**Design note: controls on the built-in browser in Claude Desktop v6.28899.2**

The built-in browser, governed by `builtinBrowserEnabled`, lets Claude read and act on web pages inside Claude Desktop. For third-party (3P) deployments, the release of 2026-11-19 changed three controls, each covering a different part of what Claude does there.

*Actions.* Where Auto mode is available, every click and drag went to Auto mode's safety check, and this held in every permission mode, not only when a person had chosen Auto mode. A click was refused if the check gave no verdict. The organization's provider ran each check, so browsing added usage on that provider.

*What Claude sees.* In Cowork, the browser hid recognized password, one-time code, card and Social Security number fields from Claude. Screenshots showed grey boxes in their place, and the page text left them out. The hiding has limits: it can miss fields, and a screenshot still shows numbers that a page prints. A card number displayed as ordinary text on an order page, for example, remains visible in a screenshot.

*Saved private-network sites.* The key `mcpPersistentAlwaysAllowEnabled` gained an effect in the browser. When it was `false`, Claude asked again before it read or acted on a saved private-network site. An organization that sets the key to `false` should expect people to see that prompt for private-network sites they had saved earlier.